**Q: I've never intercepted requests in PHP before. Could someone show me, step by step, how to attach my workspace ID to everything my Claude API client sends?**

Write a middleware, which in the Claude API PHP SDK is a closure that takes the outgoing request and a `$next` callable, and returns the response. It checks whether `anthropic-workspace-id` is already present, adds it if not, and passes the request on. The types are the `Psr\Http\Message` interfaces.

```php
use Anthropic\Client;
use Psr\Http\Message\RequestInterface;
use Psr\Http\Message\ResponseInterface;

$workspaceMiddleware = function (RequestInterface $request, callable $next): ResponseInterface {
    if (!$request->hasHeader('anthropic-workspace-id')) {
        $request = $request->withHeader('anthropic-workspace-id', 'wrkspc_...');
    }

    return $next($request);
};

$client = new Client(requestOptions: ['middleware' => [$workspaceMiddleware]]);
```

Replace `wrkspc_...` with your workspace ID. This setup is for a key that isn't scoped to one workspace, and a `workspaceID:` passed on a call still wins over it.